**How does Claude for Outlook know an email or draft has a blocked label?**

*I changed the sensitivity label on my draft and the pane said "Claude is unavailable for this email". How does it detect that, and how fast?*

That message means the email or draft has a Microsoft Purview sensitivity label that your organization blocks, a feature of Enterprise plans. Select another email, or ask your admin. Claude for Outlook gets the label from two places: Microsoft Graph for a received email, and Outlook itself for a draft. When you change a draft's label, the pane normally shows it at once. If it doesn't, Claude reads the label again the next time you do something in the pane.